**Q: Where do I record the acquisition software, the original file's name and path, and the converter when building Allotrope Simple Model output with Anthropic's instrument-data-to-allotrope skill?**

Use `data-system-document`. The skill's Field Classification Guide, in the bio-research plugin, says that a value describing software, file metadata or data provenance goes in that Allotrope Simple Model (ASM) document. The software can be whatever was used for acquisition, analysis or conversion.

The software's name goes in `software-name` ("Chromeleon", "Gen5") and its version in `software-version` ("7.3.2"). A file name such as "experiment_001.xlsx" goes in `file-name`, and a file path such as "/data/runs/2024-01-15/" goes in `file-identifier`. The guide also lists `ASM-converter-name`, under the field type "Database ID", and its example value is an allotropy version string, "allotropy v0.1.55".